**Glossary: terms in the Access Transparency transparency log and where each is defined**

Anthropic keeps a transparency log (beta) for each organization that has Access Transparency enabled, a feature available to eligible customers. The entries below give each term's meaning and the public document that governs it.

**Leaf.** The log entry that an Access Transparency event becomes. Leaves use the JSON Canonicalization Scheme, specified in RFC 8785 (https://www.rfc-editor.org/rfc/rfc8785).

**Merkle tree.** The hash structure whose root commits to every entry so far. Its algorithm is taken from RFC 9162 (https://www.rfc-editor.org/rfc/rfc9162).

**Inclusion proof.** Evidence that a given event is committed under a signed root hash. RFC 9162 supplies this algorithm too.

**Consistency proof.** Evidence that the current log still extends an earlier checkpoint, with nothing removed, changed or reordered. It is the second proof algorithm drawn from RFC 9162.

**Checkpoint.** A short signed statement, issued as the log grows, that commits to all entries through the Merkle tree hash.

**Tiles and entry bundles.** The static, cacheable pieces of hashes and entries that clients fetch in order to compute proofs themselves. The wire formats for tiles, entry bundles and checkpoints come from two C2SP specifications: tlog-tiles (https://c2sp.org/tlog-tiles) and signed note (https://c2sp.org/signed-note).

**Saved checkpoint.** A checkpoint that a verifier has kept so that it can later demand a consistency proof from it. It belongs to one organization's log. A parent organization that uses one key to read several enrolled children still holds a distinct saved checkpoint, and distinct verification state, for every child.